A friend who runs a bike shop agreed to try an unreleased repair-manual chatbot, but she worries that a runaway bug could drain her company's account. The developer was about to promise to watch usage by hand.

Claude Platform has a control for this. The chatbot uses Linked billing, part of the Claude Platform OAuth beta, where a customer links an organization and the app bills Claude usage to it. Each customer's spend cap limits what the app can bill them each month; the approval page labels it a monthly spend limit. While the app is in testing, in review, or not approved, the cap is required, the amount field starts at $50 USD, and $50 USD is the most that anyone can set. She can enter a lower figure. Testing uses real money, charged to her organization.